**Spot the bugs: one `browser_state` block, four mistakes**

An application using the Claude API's browser use tool (`browser_toolset_20260801`) with `claude-opus-4-8` attached this block to a successful click result. A `browser_state` block reports open tabs in `tabs` and events in `state_changes`. The API refused the request with `invalid_request_error`. Find the reasons before reading on.

```json
{
  "type": "browser_state",
  "tabs": [
    { "tab_id": "tab-1", "title": "Documentation", "url": "https://example.com/docs" },
    { "tab_id": "tab-1", "title": "Pricing", "url": "https://example.com/pricing" }
  ],
  "state_changes": [
    { "type": "tab_opened", "tab_id": "tab-2" },
    { "type": "download_started", "download_id": "dl-1", "url": "https://example.com/pricing/price-list.csv" },
    { "type": "download_completed", "download_id": "dl-1", "url": "https://example.com/pricing/price-list.csv" }
  ]
}
```

1. Both tabs are called `tab-1`. Each `tab_id` must be unique.
2. Neither tab is active. A non-empty `tabs` list needs exactly one `active: true` entry.
3. The `tab_opened` entry points at `tab-2`, which `tabs` doesn't list. Renaming the Pricing tab to `tab-2` repairs this and the first mistake together.
4. `dl-1` has two state changes. One block allows one entry per `download_id`, so a download that starts and finishes in the same call reports only `download_completed`.

Several repairs that look tempting would fail as well. Splitting the events across two blocks breaks the limit of one `browser_state` per result. Describing them in a new kind of content block is refused, since `text` and `image` are the only other types a member result takes. Adding `size_bytes` to a `download_started` entry introduces a field that type doesn't declare. Clearing the list to `"state_changes": []` is invalid too: silence is expressed by omitting the field or the block. Fields over their limits are rejected, and the block can't move to an error result or to a result for a non-browser tool.